After moving its database-migration agent from Claude Fable 5 to Claude Fable 5.1, a team sees every request fail with a `400 invalid_request_error`. The agent still asks Claude Opus 5.5 for planning guidance, a setup that ran fine before.

The cause lies in the pairing rules of the advisor tool, the beta Claude API feature in which an executor model consults an advisor model mid-generation. Fable 5 as executor accepts Opus 5.5. Claude Fable 5.1 and Claude Mythos 5.1 do not: no Opus, Sonnet or Haiku model can advise either of them.

With Fable 5.1 or Mythos 5.1 executing, four advisors are valid:

- `claude-mythos-5-2`
- `claude-fable-5-2`
- `claude-mythos-5-1`
- `claude-fable-5-1`

The fix is to change the `model` field inside the `advisor_20260301` tool definition to one of these IDs, leaving `claude-fable-5-1` in the request's top-level `model`.